The `fallbacks` list names the models that server-side fallback, a Claude API beta, tries after a refusal. One combination makes the API return a 400 error. The request has a schema, the requested model is Claude 5.5 or earlier, `fallbacks` lists a model later than Claude 5.5, and the request has a strict server tool other than code execution. A strict code execution tool is outside this rule.